The pull request review workflow is one of two workflows that `/install-github-app`, the Claude Code command for setting up the Claude Code GitHub Action, can add to a repository. When it is selected, Claude posts each review on the pull request itself. Not every pull request gets reviewed, because Claude skips some of them, with drafts as one example.